# How to Set Instructions for Claude

Instructions for Claude is the account-wide setting where you record general instructions for Claude to consider in its responses. Because the text applies to all of your conversations with Claude, fill it with guidance that you want in effect everywhere.

## Steps

1. Click your initials in the lower left corner.
2. Select "Settings."
3. Select "Your Claude." In the older Settings layout, select "Account."
4. Find the field labeled "Instructions." The older Settings layout labels it "Instructions for Claude."
5. Describe your instructions.

## What to write

Four kinds of content suit this setting:

- **Preferred approaches or methods.** For example: "When I ask for a plan, start from the deadline and work backward."
- **Common terms or concepts you use.** For example: "By 'the quarterly' I mean our sales summary."
- **Typical scenarios you encounter.** For example: "I often need to turn meeting notes into emails."
- **General communication instructions.** For example: "Explain technical terms the first time you use them."

## If you have used Claude Cowork

Global instructions that you used in Claude Cowork become part of Instructions for Claude once you have the new Claude experience. Open the setting by the steps above and read what is there. Confirm that the instructions are what you want, keeping in mind that this setting applies to all of your conversations with Claude.